When building the list of requests to send again after a Claude API batch has ended, include every request that expired. The Message Batches API, which processes Messages API requests asynchronously, reports these with the result type `"expired"`, and resubmission is the way to handle them. The Anthropic Python SDK code below gathers their `custom_id` values, given the batch's `id` as `batch_id`.

```python
import anthropic

client = anthropic.Anthropic()

to_resubmit = [
    result.custom_id
    for result in client.messages.batches.results(batch_id)
    if result.result.type == "expired"
]
```